`anthropic.claude-mythos-5` is the form that the Claude Mythos 5 model ID takes on Amazon Bedrock, and Bedrock is the only platform where the `anthropic.` prefix appears. The Claude API, Microsoft Foundry, Claude Models on Google Cloud (Google managed) and Claude Models on Google Cloud (Anthropic managed) all use the shorter `claude-mythos-5`. The model is available only to organizations verified through Anthropic's verification programs.